Three administrators at a university research lab share the job of deciding which GitHub accounts are permitted for the Claude GitHub App. They note their edits in a chat thread, which is often forgotten, so nobody is sure when the list last changed.

The Claude Compliance API already records these edits. Its activity type `github_app_link_allowlist_updated` is logged when the organization's allowlist of GitHub accounts for the Claude GitHub App is turned on or off, and also when the accounts on the list are changed. A single filter on `GET /v1/compliance/activities` therefore covers toggles and membership edits alike:

```http
GET /v1/compliance/activities?activity_types[]=github_app_link_allowlist_updated
```

Linking or unlinking an actual installation of the App is tracked elsewhere in the feed, under `github_app_installation_linked` and `github_app_installation_unlinked`.